**Q: I have a working Python script that calls Claude Opus 5.5. What's the smallest edit to make it generate quicker, and does reading the reply change?**

Add one keyword argument, `speed="fast"`, to your existing `messages.create` call in the Python SDK. That turns on fast mode, which runs the same model at up to 2.5x the output tokens per second, at premium pricing. You print the reply by looping over the content blocks and picking the text ones:

```python
import anthropic

response = anthropic.Anthropic().messages.create(
    model="claude-opus-5-5",
    max_tokens=4096,
    speed="fast",
    messages=[{"role": "user", "content": "Draft a changelog entry for a CSV export feature"}],
)

for block in response.content:
    if block.type == "text":
        print(block.text)
```

This form doesn't apply on Microsoft Foundry, where you omit `speed` and target a `claude-opus-5-5-fast` deployment.